Some organizations can skip the access request and send `speed: "fast"` requests to the Claude API right away. That is the case when the model is among those with a built-in allowance and the organization's usage tier qualifies. The allowance is called a default fast mode rate limit, and it doesn't exist for every model or every tier. Developers planning around Claude Opus 5 should note that its fast mode has research preview status.